Budgeted thinking, sent from the Anthropic PHP SDK as `thinking: ['type' => 'enabled', 'budgetTokens' => N]` with N a token count, has three levels of support across Claude models. Models older than Claude 4.6 use it as their extended thinking mode. Opus 4.6 and Sonnet 4.6 treat it as deprecated. Fable 5/5.1/5.2, Mythos 5/5.1/5.2, Opus 4.7+ and Sonnet 5+ have removed it, and they return a 400 when it is sent. For the last two groups, adaptive thinking (`['type' => 'adaptive']`) is the mode to use.